The bakery that Lucía manages has twelve employees, a handbook saved as one document, and no HR software of any kind. A new hire asks about sick days, and she wonders whether an AI tool can help when there is nothing to hook it up to.

It can. The `/policy-lookup` command in the human-resources plugin from Anthropic's knowledge-work-plugins repository always works standalone, meaning without any connected tools. In that mode Lucía can ask any policy question in plain language, or paste the employee handbook so that Claude searches it, and the answers are meant to be clear and free of jargon. Connecting a knowledge base or an HRIS (the HR information system) adds automatic search and employee-specific details, but the command doesn't depend on either. Lucía pastes the handbook, asks how sick leave works for her staff, and passes the answer along.